Setting `thinking.display` to `"titles"` changes what fills each thinking block in a streamed Claude Messages API response. Thinking titles, short status lines about what Claude is working on, stand where the summary of the thinking would otherwise be. One request therefore returns titles or summaries and never the two together. The feature is in beta, so the request also has to send `thinking-display-titles-2026-12-01`.